**Our team keeps its data in Oracle. Am I right that there's a plugin in the Claude marketplace for working with it, and has Anthropic checked it?**

Yes, the plugin is called OracleDB, and it is listed among the plugins in the Claude marketplace on claude.com. The listing marks it as "Anthropic verified." Its description is a single sentence: "Connect, query, and interact with Oracle Databases and their data." That sentence names three activities: connecting to an Oracle Database, running queries against it, and interacting with the database and the data that it holds. To find the plugin, look for the name OracleDB, written as one word, or open its page at https://claude.com/marketplace/plugins/oracledb.